Claude Code had changed the working life of Professor Daniel MacArthur of the Garvan Institute of Medical Research, by his own account in Anthropic's customer Q&A. His words were: "Claude Code has completely transformed the way that I work as a scientist and as a leader." He said he had used it to build new data visualization portals, to make sense of complex data sets, to learn new topics and to bring together information to make better decisions.